**Q: Title page fields in the anthropics/healthcare clinical trial protocol template?**

The title page of `FDA-Clinical-Protocol-Template.md`, which ships with the clinical-trial-protocol skill in Anthropic's anthropics/healthcare repository, asks for these items in order:

- Title
- Protocol Number
- National Clinical Trial (NCT) number, if available
- Principal Investigator
- IND/IDE Sponsor, if applicable (IND stands for Investigational New Drug, IDE for Investigational Device Exemption)
- Funded by, naming the National Institutes of Health (NIH) Institute or Center (IC)
- Version Number, written as v.x.x
- Date

Angle brackets mark the places where trial-specific information goes, as in `Version Number: v.<x.x>` and `<Day Month Year>`. Two fields carry conditions: the NCT number is entered if one is available, and the sponsor name is entered if applicable.